After upgrading her university department's Claude apps gateway, Ingrid sees new warnings when it starts and wants to know whether her policies need attention.

Claude Code 2.1.319 added two kinds of start-up warning to the Claude apps gateway. The first concerns policies that have no `desktopHome` and rely on either of these:

```
coworkTabEnabled: false
chatSessionRetentionDays
```

That warning was added ahead of Claude Desktop's November 10 change. The second is a boot warning for a case where one policy lists a custom model id by name and another policy's `availableModels` also allows that id.

Ingrid checks her policies accordingly. She looks for any that lack `desktopHome` while depending on those two settings, and for custom model ids named in one policy that another policy's `availableModels` also lets through.